On a teammate's fresh laptop, the helper script for a birdwatching log app failed at its very last step. The call to the Claude API succeeded, but the JSON was then piped into `jq` to pull out a single value, and `jq` wasn't installed there.

The dependency goes away if the script calls Claude through `ant`, the command-line tool for the Claude API. `ant` has a built-in query option, `--transform`, that extracts fields from the response itself. A Messages API response from `ant messages create` is a full object with fields such as `id`, `content`, `stop_reason` and `usage`, and `--transform` is how a script selects the part that it wants. Because the filtering ships inside the CLI, the teammate installs and authenticates `ant` and has no separate JSON tool to add.